**A morning result and an evening result**

Timing one Claude API change at two different hours can produce two different savings, because time of day and traffic load both affect the seconds involved. The model, the workload and the network affect them too. With five such influences in play, no fixed figure can be attached to an improvement ahead of time, and the expectation given for a latency lever indicates direction only.